**What does the output of the Engineering plugin's `/standup` look like?**

It is a short Markdown document. The `/standup` skill in Anthropic's `knowledge-work-plugins` repository gives Claude this template:

```markdown
## Standup — [Date]

### Yesterday
- [Completed item with ticket reference if available]
- [Completed item]

### Today
- [Planned item with ticket reference]
- [Planned item]

### Blockers
- [Blocker with context and who can help]
```

Under the dated heading come three parts. Yesterday lists completed items, with ticket references where they are available. Today lists planned items with their ticket references. Blockers states each obstacle along with its context and the person who can help.